The gap-surfacer skill in the regulatory-legal plugin of Anthropic's claude-for-legal repository treats "we're not going to fix this" as a valid decision about a compliance gap, but one that should be documented. Its template rationale for risk-accepting a gap has two parts, the reason the requirement doesn't apply and a trigger for looking again:

```
Rationale: "Requirement applies only to [condition we don't meet]. Revisit if [trigger]."
```